**Q: I'm on the last screen of Claude Tag setup and I can't click the launch button. Slack is paired fine. What am I missing?**

Check whether the screen lists public channels. In Step 4 of setup for Claude Tag, which is Claude working in your team's Slack, `Launch Claude Tag` stays unavailable until you select at least one channel, if the step lists any. Claude Tag joins the public channels you select at launch. Pick one, such as your pilot channel, and then press `Launch Claude Tag`. If you left the page and came back, note that your pairing is saved but your choices on the Launch step aren't, so you'll need to select the channel again.